**Two parser assumptions to remove**

A translation agency's in-house verifier was written when things were simple. It reads exactly one signature line, and it parses every key in a list before looking at the key's type.

Both habits need fixing before February 5, 2027. The program checks checkpoints (signed statements of log contents) from the Access Transparency transparency log, a beta part of the Compliance API. From that date each checkpoint has an ECDSA signature plus an ML-DSA-65 signature, and `log_keys` in the `GET /v1/compliance/transparency_log/keys` response lists the `ml_dsa_65` key once it signs.

A custom verifier must make two changes:

1. Accept checkpoints that contain several signature lines.
2. Read each key's `algorithm` first, and pass over an unsupported key before attempting to parse its `verifier_key`.

A signature line whose key hash the verifier does not hold is ignored.